**Q: Which models have the smaller windows in Claude Cowork? I'd like to know before I start a long task.**

Four models fall below 1M tokens in Claude Cowork on paid Claude plans (Pro, Max, Ultra, Team, Enterprise):

| Model | Context window in Cowork |
| --- | --- |
| Claude Haiku 5.5 | 500K tokens |
| Claude Opus 4.6 | 200K tokens |
| Claude Sonnet 4.6 | 200K tokens |
| Haiku 4.5 | 200K tokens |

The context window is how much content the model can take in at once. Sizes you know from chat don't always carry over. Claude Haiku 5.5 has 1M tokens in chat and 500K in Cowork, while Claude Opus 4.6 and Claude Sonnet 4.6 have 500K in chat and 200K in Cowork.